Content blocks, stream events and deltas from the Claude API each come in several variants, and Go code reaches a variant's fields through its concrete type. A tool request is an `anthropic.ToolUseBlock` with `Name` and `Input`, and response text is an `anthropic.TextBlock` with `Text`. During streaming, an `anthropic.ContentBlockDeltaEvent` has a `Delta` that can be an `anthropic.TextDelta` with `Text`. The Anthropic Go SDK exposes the variant in every one of these cases through `.AsAny()`.

```go
switch eventVariant := event.AsAny().(type) {
case anthropic.ContentBlockDeltaEvent:
	switch deltaVariant := eventVariant.Delta.AsAny().(type) {
	case anthropic.TextDelta:
		print(deltaVariant.Text)
	}
}
```